**Docker Compose deployments and session files**

Docker Compose, as a way to run self-hosted Claude Managed Agents, keeps each session's `/workspace` files in a volume on the Docker host. The files remain until the stack removes that volume, and a stack that is stopped removes none. While they are there, everyone in the host's `docker` group can read them. That includes clones of private repositories.